**Q: What does each task entry contain in the report from the Claude Cookbook "Tool evaluation" notebook?**

The Python notebook, published September 10, 2025, has multiple agents each run one evaluation task independently, then collects the results in an evaluation report. Every task entry lists these fields:

- **Prompt**: the task given to the agent.
- **Ground Truth Response**: the expected answer.
- **Actual Response**: the answer the agent gave.
- **Correct**: ✅ or ❌.
- **Duration**: the time the task took, in seconds, such as `20.41s`.
- **Tool Calls**: call counts and timings for each tool.
- **Summary**: the agent's account of the steps it took.
- **Feedback**: the agent's critique of the tools it was given.

In the sample report, the pH task showed `4.46` for both the ground truth and the actual response, was marked ✅, and took 38.37s.